**Q: New to the claude-code-action codebase. Any TypeScript gotchas before my first PR?**

Two come up in the CLAUDE.md of anthropics/claude-code-action. The first is strict TypeScript: `noUnusedLocals` and `noUnusedParameters` are both enabled, so an unused variable makes the typecheck (`bun run typecheck`) fail.

The second concerns `GitHubContext`, which is a discriminated union type. Entity-specific fields such as `context.issue` and `context.pullRequest` are only to be accessed after a call to `isEntityContext(context)`:

```ts
if (isEntityContext(context)) {
  // access context.issue or context.pullRequest here
}
```

Call that check first whenever your code touches those entity-specific fields.